**We wrote a helper that slices off the oldest turns before every Claude request. With threshold compaction enabled, does it need to learn where the summary starts?**

It doesn't, and the trimming job can be left to the API. With threshold compaction (beta, header `compact-2026-01-12`), your client's duty is to append each response to the message list in full, including any `compaction` block, which is the content block holding the summary. In Python:

```python
messages.append({"role": "assistant", "content": response.content})
```

When you send the next Messages API request, the API automatically drops every content block that comes before the `compaction` block and continues the conversation from the summary. Your array can still contain the older messages when it goes out.